**I dumped raw audio from a Zoom Video SDK session on Windows into a .pcm file. What do the ffplay options in the Zoom plugin's example mean?**

The raw audio capture guide in the Zoom plugin, part of Anthropic's knowledge-work-plugins repository, plays the captured file like this:

```cmd
ffplay -f s16le -ar 32000 -ac 1 audio.pcm
```

Each flag describes one property of the PCM (uncompressed audio) data. `-f s16le` declares signed 16-bit little-endian samples. `-ar 32000` sets the sample rate to 32000 Hz. `-ac 1` means mono, and you switch to `-ac 2` when the audio is stereo. The guide's `ffmpeg` command for converting the capture to WAV takes those same three flags.